A chain of tyre-fitting garages wants a weekly report on what four rival garages charge per tyre. Before the first run, the developer checks what the agent needs in order to see today's prices.

With Claude Managed Agents in TypeScript, a job that reads live web data under `limited` networking needs two settings in two places. On the agent, the built-in web tools must be switched on:

```typescript
configs: [
  { name: "web_fetch", enabled: true },
  { name: "web_search", enabled: true },
],
```

On the environment, which defines the sandbox where the session runs, the four rivals' sites go in `allowed_hosts`. Enabling the tools isn't enough by itself: with no hosts listed, `web_search` and `web_fetch` return no page and no search result. The list also has a wider effect than the web tools, because every listed host is open to the sandbox as well.